**`using var tracerProvider`: the builder chain for Anthropic C# SDK tracing**

`using var tracerProvider` declares the variable that holds the OpenTelemetry tracer provider collecting spans from the Anthropic C# SDK. Its value comes from four chained calls. `Sdk.CreateTracerProviderBuilder()` starts the builder, `.AddSource("com.anthropic.sdk.csharp*")` subscribes to the SDK's spans, an exporter such as `.AddConsoleExporter()` prints each span to the console, and `.Build()` completes the chain. The declaration must run before the first call that should be traced.

```csharp
using OpenTelemetry;
using OpenTelemetry.Trace;

using var tracerProvider = Sdk.CreateTracerProviderBuilder()
    .AddSource("com.anthropic.sdk.csharp*")
    .AddConsoleExporter()
    .Build();
```